**Q: Our cohort retention curve has gone flat. That means we've stalled and should worry, correct?**

Flattening is the good shape. The metrics-review skill in Anthropic's product-management plugin says to plot retention curves by cohort, and it reads a flattening curve as a stable retained base. The worrying shapes are an initial drop-off, which signals an activation problem, and a steady decline, which signals an engagement problem. The skill also advises comparing cohorts over time: newer cohorts retaining better than older ones means product improvements are working. It recommends segmenting retention by activation behavior too, such as users who completed onboarding versus those who did not, or users who used a given feature versus those who did not.